**`caller` on browser tool use blocks**

`caller` is an optional field on the browser tool use blocks of the Claude Platform's beta Messages API, such as `BetaBrowserScreenshotToolUseBlock`. A tool use block is the object with `type: "tool_use"` that represents a call to a tool. The field's type is `BetaToolUseCaller`, and it says which party invoked the tool call: the model directly, or a server tool on its behalf.

```
caller: optional BetaToolUseCaller
```